**Giving an account permission to run Claude Code on Google Cloud**

Before a developer's Google account, or the service account behind a CI job, can run Claude Code against Claude Models on Google Cloud (Anthropic managed), it needs an IAM role on the Google Cloud project. The requirement covers each identity separately, so three developers and one service account means four identities that all hold the role. That role is `roles/claude.user`.